The DCF command of the financial-analysis plugin, in Anthropic's anthropics/financial-services repository, runs two skills one after the other. It directs Claude to load the comps-analysis skill first, which builds trading comps (comparable public company data), and afterwards the dcf-model skill, which constructs the discounted cash flow valuation. The command refers to them like this, in this order:

```
skill: "comps-analysis"
skill: "dcf-model"
```